Tool-side timeouts are limits that a developer enforces in their own tool execution, and they are a recommended precaution for programmatic tool calling on the Claude API. In that feature, which requires code execution version `code_execution_20260120` or later, Claude's code pauses for each tool result and raises a `TimeoutError` if none arrives within about 4 minutes. The companion precaution is to consider breaking a long operation into smaller chunks.